Routing Claude Code through an LLM gateway or proxy with a custom `ANTHROPIC_BASE_URL` leaves its operational telemetry outside a Claude Enterprise organization's customer-managed encryption key (CMEK). A team that prefers to switch this telemetry off can do so with one environment variable, `DISABLE_TELEMETRY`, given the value `1`. The shell command is:

```bash
export DISABLE_TELEMETRY=1
```